A log line such as "Succeeded: 4980" after a 5,000-request Claude job doesn't require reading the individual results. The tally sits on the batch object itself. With the Message Batches API in the Anthropic Java SDK, retrieve the `MessageBatch` through the SDK client so that its state is current, then follow `requestCounts()` to `succeeded()`.

```java
batch = client.messages().batches().retrieve(batch.id());
System.out.println(batch.id() + " succeeded: " + batch.requestCounts().succeeded());
```